**A colleague told me the Docusign plugin for Claude has nothing for reminders or for changing recipients. Is that true?**

Your colleague is mistaken on both points. The Docusign plugin's listing in the Claude marketplace includes three tools for recipients and reminders among its 24. The reminder tool is called `sendReminder`. For recipients there are two: `listRecipients`, whose name refers to listing them, and `updateEnvelopeRecipients`, whose name refers to updating the recipients of an envelope. These sit in the same tool list as the plugin's other envelope tools, such as `createEnvelope` and `updateEnvelope`.